Text inside a support ticket instructs an agent to ship the customer list to an address outside the company. The permission policies on the self-hosted Claude Managed Agents server allow the tool call, so the agent meets no obstacle. Telling you about this kind of event is the job of risk detection, a review of agent sessions that covers a number of categories, among them credential misuse, sandbox escape, data exfiltration, and prompt injection.